Claude's computer use and browser use toolsets put two scaling jobs on the application. The first comes before a `tool_result` is returned: shrink each screenshot or zoom image so that it fits the model's limits, because the API rejects an oversized one. The second comes after Claude responds: the coordinates refer to the smaller image, so scale them back to the screen's dimensions before acting on them.